**I'm inspecting `Agent` tool calls in my Python Agent SDK messages. What are the basic input fields I should expect?**

Two string fields define the work for Claude Code's `Agent` tool, which launches a new agent: `description` is a short label of 3-5 words, and `prompt` is the task the agent should perform. Several other fields can be `None`:

```python
{
    "description": str,
    "prompt": str,
    "subagent_type": str | None,
    "run_in_background": bool | None,
    "name": str | None,
    "isolation": "worktree" | "remote" | None,
}
```

`subagent_type` picks the type of specialized agent, `name` names the spawned agent, and `run_in_background` is a boolean for background execution. `isolation` sets how the agent's changes are isolated, either `"worktree"` or `"remote"`. This excerpt isn't the full list; the input also has `model` and `effort`, plus the deprecated, ignored `team_name` and `mode`.